**No panics and no leaked credentials in Anthropic's Rust client**

A Rust library that calls the Claude API receives input it doesn't control, from the API, the network and the environment, and none of that input is allowed to cause a panic in library code. Credentials stay out of anything formatted with `Debug` or `Display`, and error messages report what happened in lower case with no closing full stop. These requirements come from CLAUDE.md, the contributor file of Anthropic's Rust SDK in the repository anthropics/anthropic-sdk-rust.